A prompt that leaves out background forces the tool to guess, while a prompt that supplies the background at the outset does not. Anthropic uses this contrast as its test of prompt quality for Claude Cowork. In the Claude Cowork Product Guide, the practice of providing needed context at the beginning is called front-loading, and it is the mark of a good prompt. Making Claude Cowork guess is the mark of a bad one.